**Signeasy plugin: signature-request tools**

The Signeasy plugin for Claude, which tracks contract status, activity and signers, includes three tools concerned with signature requests:

```
signeasy_create_signature_request
signeasy_create_signature_request_preview
signeasy_cancel_request
```

By name, the first creates a signature request, the second creates a preview of one, and the third cancels a request. All three appear among the 24 tools on the plugin's Claude marketplace listing.